**Q: I assume each skill in my Claude Code plugin has to be zipped up separately before I share it. What's the packaging step?**

There isn't one. The skill-development skill in Anthropic's plugin-dev plugin (repository anthropics/claude-plugins-official) covers this under the heading "No Packaging Needed". Plugin skills are distributed as part of the plugin and not as separate ZIP files. Users get the skills when they install the plugin. A skill stays in its own subdirectory of the plugin's `skills/` directory, where Claude Code discovers it automatically by looking for subdirectories that contain a `SKILL.md` file.